Two macOS traits affect a self-hosted worker for Claude Managed Agents (beta). First, the root volume can't be written to, so an attempt to make `/workspace` with `mkdir` fails. The fix is to point the worker's working directory at a writable location, such as a folder named `workspace` under your home directory. Second, the worker runs shell commands through `/bin/bash` without checking `PATH`, and on a Mac that path holds the system Bash, version 3.2.